Plain text or markdown alone does not settle which Zoom Team Chat interface to use, because either one can send those formats. Images are also available on both sides, marked rich for the bot-level option and basic for the user-level option. The Zoom Plugin's API Selection Guide records this overlap between the bot-level Zoom Chatbot API and the user-level Zoom Team Chat API.